A technology reporter drafting a profile of an AI search company needs to know who started it and what those people did before. For You.com, the productivity platform that uses Claude and other large language models, Anthropic's customer story names two AI pioneers whose vision the company emerged from. Richard Socher is described there as the fourth most-cited researcher in Natural Language Processing (NLP) and as the former Chief Scientist at Salesforce. Bryan McCann previously led AI research at Salesforce and was You.com's CTO at the time of the story. Both men therefore came from AI work at Salesforce, a link the reporter can use in the opening paragraphs, attributing the citation ranking to Anthropic's story.